A published, non-private design system can reach Claude shared with an entire organization when an owner runs "Move everything" from standalone Claude Design. An owner can spot candidates in advance by viewing the standalone Design systems tab as a list and reading its Published column. The alternative outcome is that moved work is shared with just its owner and people added by name. Which one happens, outside the HIPAA-ready configuration, depends on whether Organization-wide sharing is on or off at the time the move runs.